# Runbook: which browser toolset failures need an operator

This runbook covers services that run the beta browser toolset from the Anthropic Python or TypeScript SDK with a custom driver, the subclass whose methods (members) operate the browser.

**Failures that Claude sees, with the run continuing**

- A `ToolError`: Claude reads its message as an error result.
- Any other exception apart from `ToolsetUsageError`: Claude reads `ClassName: message` in Python or `Error: message` in TypeScript, again as an error result.
- A call to a member that the driver never implemented: the SDK returns an error.

None of these ends the job.

**Failures that Claude never sees**

`ToolsetUsageError` stops the run and gives Claude nothing. Neither the tool runner (the SDK helper that runs the agentic loop) nor `tool_result` (`toolResult` in TypeScript) catches it, so it surfaces in whichever code called them. Attach your alerting there. Check these causes:

1. A configuration error in the toolset.
2. A misuse of the SDK during a call.
3. A call made after `close`.
4. An exception inside the state report method, `_browser_state` in Python or `browserState` in TypeScript.

**Why cause 4 deserves attention**

The exception's type makes no difference in that method. Even a `ToolError`, which is recoverable when a member raises it, leads the SDK to raise `ToolsetUsageError`. The method also runs often: the SDK calls it after each call that returns a result, refused and failed calls included. Only successful results end with the `browser_state` block built from the report, and error results carry none, yet the method is still called for them. It therefore has to work just after a member has failed.